**Q: Am I right that the incidents used to test On-Call Kit playbooks have to be different from the ones the playbooks were built on?**

Yes. The first step of the replay protocol in Anthropic's On-Call Kit (`eval/replay.md`) is selecting holdouts, meaning 5–10 resolved incidents that the playbooks were not mined from. Setup drafts the playbooks from a team's incident history, and the holdouts must sit outside that material. Age matters in both directions: each holdout should be recent enough that the systems involved still exist, and old enough to be fully resolved. The protocol also requires listing every holdout, with links, in the results file, `eval/replay-results.md`.